**What verdict categories should verifier agents return in a fact-checking workflow? True/false feels too coarse.**

The Claude Cookbook fact-check example, a Claude Code dynamic workflow launched from the Python Agent SDK, uses three. Each verifier is a subagent assigned to one claim, and it returns its verdict as structured output:

- `"confirmed"`: a source document directly supports the claim, and the verifier quotes the supporting line.
- `"contradicted"`: a document conflicts with the claim, and the verifier quotes the conflicting line and states the correct figure.
- `"unverifiable"`: no document covers the claim.

Verifiers must quote the exact lines they relied on, and the prompt also tells them to watch for subtle differences between what a document says and what the draft claims it says. In the example, "NPS of 71" is contradicted because the survey says 62.